Homeowners use a renovation app to learn which permits a deck needs. The developer's workaround is a paragraph in the prompt asking the agent to stick to government sites, skip enormous pages and remember the town.

Claude Managed Agents (beta, header `managed-agents-2026-04-01`) offers configuration for all three. The built-in toolset, `agent_toolset_20260401`, has a `configs` array of per-tool settings. Beyond `enabled` and `permission_policy`, the entries for `web_search` and `web_fetch` accept:

- Domain lists, which control the sites that the web tools can reach
- A cap on fetched content
- A search location, which localizes search results

The developer moves the permit-office domains, the content limit and the location into those entries. On Amazon Bedrock, web fetch and web search aren't available; for web search there, an agent can use AWS's Web Search Tool through Amazon Bedrock AgentCore Gateway.